While negotiating a protective order, a litigation associate wants wording that would let her team load confidential documents into Claude for review, and she is unsure what a court would accept.

Anthropic's June 2026 guidance on Claude for legal work points to two decisions. *Morgan v. V2X* (D. Colo.) approved protective-order language permitting parties to upload confidential information to an AI tool whose provider is contractually barred from training on, retaining, or disclosing it beyond what's necessary to render the service. *Warner v. Gilbarco* (E.D. Mich.) emphasized that work-product protection can be waived by disclosure to an adversary but typically is not waived by disclosure to a third party under a duty of confidentiality. Anthropic says its commercial terms for Claude are built around this line. Neither ruling is an appellate decision, other courts may differ, and Anthropic's view is not legal advice.